**In Python, how do I make a request blow up loudly when an old thinking block no longer matches? A typed config would be nice.**

Set `prefix_mismatch_behavior` to `"error"` inside `block_binding`. The Python SDK type is `BetaThinkingConfigParam`:

```python
from anthropic.types.beta import BetaThinkingConfigParam

THINKING: BetaThinkingConfigParam = {
    "type": "adaptive",
    "block_binding": {"prefix_mismatch_behavior": "error"},
}

reply = client.beta.messages.create(
    model="claude-fable-5-1",
    max_tokens=8192,
    betas=["compact-2026-09-04", "thinking-binding-controls-2026-08-01"],
    thinking=THINKING,
    messages=history,
)
```

On a model that runs the prefix check, such as Claude Fable 5.1, the Claude API then returns a 400 when a thinking block doesn't match the conversation that produced it. The setting is in beta and requires the `thinking-binding-controls-2026-08-01` header. The other header shown, `compact-2026-09-04`, covers compaction.